**Worked example: replacing the agent behind a price-watch schedule (self-hosted Claude Managed Agents)**

A team runs a scheduled deployment, a schedule that starts sessions, on its self-hosted Claude Managed Agents server. The agent reads product pages with `web_fetch`. The team decides to retire that agent and write a new one.

**Step 1: the old agent is archived.** The scheduled deployment turns up archived as well, because the server archives any scheduled deployment whose agent is archived. The way forward is another scheduled deployment that uses an active agent.

**Step 2: saving the new agent returns `400`.** Its web tool configuration doesn't fit the server's `web_tools` settings. The same error would come back on starting a session with it, for as long as the two disagree. The team could change the server's settings, but edits the agent instead, and the save succeeds.

**Step 3: a manual trial.** In a test session, the client sends a product URL in a user message, and `web_fetch` still fails. The page turns out to redirect to another site. Sending the final URL in place of the original is the fix.

**Step 4: the new schedule.** The team creates a scheduled deployment with the new agent. Days later no sessions have started, although the state reads active. The runs explain it: each one reports an error. An active state means only that the schedule continues, and every run will fail until that error is fixed, so the team works from the error that the runs show.